At a 3D-printing shop, each order gets an agent that checks a model file for printability inside a fresh container. The shell script that starts those containers knows a job has arrived, yet it needs to learn which model file to download.

The shop uses Claude Managed Agents (beta) with self-hosted sandboxes, where the `ant` CLI claims work and calls the shop's spawn script through `ant beta:worker poll --on-work`. The order service has already written the file's S3 path into the session's `metadata`. The script gets it in three moves:

1. Take the session ID from the claimed work item.
2. Call `GET /v1/sessions/{session_id}`.
3. Read `metadata` (`Metadata` in C# and Go) on the returned session.

The lookup is necessary because the work item has the ID but no metadata. With the path in hand, the script places the model in the working directory before any tool runs.